On a Friday afternoon, Marek, a backend developer at a logistics company, sees that last night's automated build failed. He would like to ask Claude to look at what happened, read through the output, and kick off a fresh run, instead of clicking through several screens himself. His company's CI/CD runs on TeamCity.

The TeamCity CLI plugin in the Claude plugin marketplace covers these jobs. According to its listing, the plugin enables Claude to explore builds, view logs, start jobs, and manage queues and agents, and the listing adds "and more" after that list. Marek's three requests map onto the first three items: exploring builds to find the failure, viewing its logs, and starting a new job. The plugin is an agent skill that works with TeamCity using the `teamcity` CLI, and its listing is at https://claude.com/marketplace/plugins/teamcity-cli.